Getting started on a consumer or merchant commerce agent involves harnesses, patterns and guardrails, and Anthropic teaches how to begin with all three in one webinar. The same session promises to cover the patterns that mark successful deployments, along with the key use cases that appear across industries and applications. Anthropic offers it on demand under the title "Building Claude Commerce Agents."